Anthropic's Message Batches API and its streaming Messages API both suit Claude API work that runs long. Consider one of them for long-running requests, especially those over 10 minutes, and avoid a large `max_tokens` value unless you use one of the two. The reason is the network: some networks might drop an idle connection, and the request can then fail or time out with no response from Anthropic. The Message Batches API adds a specific benefit where reliability is doubtful, because the client polls for results and does not need an uninterrupted connection.